**Code review: the `env` block of a Claude Code settings file**

The author's team works with `opusplan` and authenticates through Workload Identity Federation. The proposed `settings.json`, with placeholders for real IDs:

```json
{
  "env": {
    "ANTHROPIC_DEFAULT_OPUS_MODEL": "<opus-model-id>",
    "ANTHROPIC_DEFAULT_OPUS_MODEL_SUPPORTED_CAPABILITIES": "effort thinking",
    "ANTHROPIC_SMALL_FAST_MODEL": "<haiku-model-id>",
    "ANTHROPIC_FEDERATION_RULE_ID": "<rule-id>"
  }
}
```

**Comment 1: only half of `opusplan` is pinned.** `opusplan` takes its model ID from `ANTHROPIC_DEFAULT_OPUS_MODEL` while Plan Mode is active. Outside Plan Mode it takes the ID from `ANTHROPIC_DEFAULT_SONNET_MODEL`. To pin both states, add the Sonnet variable.

**Comment 2: the capability list has the wrong separator.** This variable lists the capabilities that the pinned model supports, and the list is comma-separated, as in `effort,thinking`. The same format holds for `ANTHROPIC_DEFAULT_SONNET_MODEL_SUPPORTED_CAPABILITIES`, `ANTHROPIC_DEFAULT_HAIKU_MODEL_SUPPORTED_CAPABILITIES` and `ANTHROPIC_DEFAULT_FABLE_MODEL_SUPPORTED_CAPABILITIES`.

**Comment 3: a deprecated variable.** `ANTHROPIC_SMALL_FAST_MODEL` names the Haiku-class model for background tasks and is deprecated. The model in `ANTHROPIC_DEFAULT_HAIKU_MODEL` is used for background functionality, so move the ID there. That variable also determines what the `haiku` alias resolves to.

**Comment 4: the federation pair is incomplete.** The federation rule ID in `ANTHROPIC_FEDERATION_RULE_ID` is set together with the organization ID in `ANTHROPIC_ORGANIZATION_ID`, which is missing.

The revised block:

```json
{
  "env": {
    "ANTHROPIC_DEFAULT_OPUS_MODEL": "<opus-model-id>",
    "ANTHROPIC_DEFAULT_OPUS_MODEL_SUPPORTED_CAPABILITIES": "effort,thinking",
    "ANTHROPIC_DEFAULT_SONNET_MODEL": "<sonnet-model-id>",
    "ANTHROPIC_DEFAULT_HAIKU_MODEL": "<haiku-model-id>",
    "ANTHROPIC_FEDERATION_RULE_ID": "<rule-id>",
    "ANTHROPIC_ORGANIZATION_ID": "<organization-id>"
  }
}
```

A running session applies the new and changed values to its environment when the file is saved. The removal of `ANTHROPIC_SMALL_FAST_MODEL` takes effect the next time `claude` launches.